Two routes exist for getting your own directions to Claude without burying them in a tool's output, and one of them depends on the model. The first is a `user` turn following the `tool_result` block, which returns the tool's data on the Claude API. The second, restricted to models that support it, is a mid-conversation system message. Confirm that your model is among the supported ones before building on that route. Either way, the tool result itself stays limited to data.